**How to check and renew the Sentry credential in the Sentry autofix quickstart**

Sessions in the Sentry autofix quickstart (anthropics/claude-quickstarts, built on Claude Managed Agents) reach Sentry's MCP server with a credential stored in an Anthropic vault. The credential holds an access token and a refresh token.

**1. Let Anthropic refresh it.** Before a session connects, Anthropic checks the access token. If the token has expired, Anthropic exchanges the refresh token at the token endpoint recorded in the credential. You sign in again only when this refresh fails.

**2. Recognize a failed refresh.** The exchange stops working when someone revokes the grant in Sentry, when the Sentry session behind it lapses, or when Sentry rejects the refresh token. The next session fails with `mcp_authentication_failed_error`, and any webhook you have registered receives `vault_credential.refresh_failed`.

**3. Probe the credential.** You can do this at any time. Find the vault ID in `claude-lock.json` under `./agents/issue-fixer/vault.yaml`, list the credentials to get the credential ID, and validate:

```bash
ant beta:vaults:credentials list --vault-id <vault-id>      # find the credential ID
ant beta:vaults:credentials mcp-oauth-validate \
  --vault-id <vault-id> --credential-id <credential-id>
```

The status is `valid`, `invalid` or `unknown`, reported with the refresh or MCP step that failed.

**4. Sign in again.** The login helper archives the old credential and stores a new one:

```bash
npm run sentry-login
```

**5. Read the result.** Right after storing the credential, `sentry-login` runs the same probe as step 3 and prints `credential: validation status <status>`.